**Letting an action through untouched**

A graduate student named Hiro uses a Claude agent to run analysis scripts for his ecology thesis. He wants to see each command first, and when he agrees, he wants precisely that command to run. His first attempt rebuilt the parameters by hand, field by field.

None of that copying is needed in the Claude Agent SDK. The approval callback already receives the tool's parameters as its second argument. To approve a call as-is, pass that argument through unchanged in the allow result, and the tool executes exactly as Claude requested.

```python
async def can_use_tool(tool_name, input_data, context):
    print(f"Claude wants to use {tool_name}")
    approved = await ask_user("Allow this action?")

    if approved:
        return PermissionResultAllow(updated_input=input_data)
    return PermissionResultDeny(message="User declined")
```

`ask_user` represents Hiro's own prompt code. In a TypeScript `canUseTool` callback, the matching line is `return { behavior: "allow", updatedInput: input };`.